**Has anyone actually used agent view to run lots of Claude Code sessions at the same time? What does that workflow look like?**

Anthropic reported this as one of the patterns it saw among early users when it launched agent view for Claude Code on May 11, 2026. Those developers scaled up the number of concurrent sessions by dispatching several ideas at once. Each idea could optionally be paired with a skill. They then came back later to a list of pull requests ready for review. Agent view supports this because it collects all Claude Code sessions in one place and shows which are working, waiting or done.